Most queries need only a few tools, even when a Messages API request connects several Model Context Protocol (MCP) servers that offer dozens between them. To have just the relevant ones surfaced per query with the beta MCP connector, consider marking the toolsets for deferred loading:

```json
{ "type": "mcp_toolset", "mcp_server_name": "example-mcp", "default_config": { "defer_loading": true } }
```

The `defer_loading` setting is meant to be enabled together with the Tool search tool, and the pairing is a recommendation for large tool sets, not a requirement.